**Slow SSH routes from Claude Desktop on Mac and Linux**

A route to a remote host can take time to come up when it passes through a jump host or a proxy command, and the jump host's sign-in dialog used to close after 30 seconds. Claude Desktop v4.4212.0, released 2026-10-29, addressed both for Code: it removed that 30-second closing of the ProxyJump dialog, and it lengthened the second connection attempt on Mac and Linux. The longer attempt applies only when ConnectTimeout is not set in the SSH config.